**Checking a command's reply in a Claude Code mod test**

Priya maintains a Claude Code mod, plugin code whose hooks handle Claude Code's events. Her first TypeScript test printed the reply of a `/ping` command, and she read the output by eye after every change.

The test kit in the `claude-code/testing` module replaces that habit with `expect`. It has its own set of assertions, including `toBe`, `toEqual` and `toHaveLength`. The value goes inside `expect(...)` and the assertion follows it. Adding `.not` ahead of the assertion checks the opposite.

```typescript
import { expect, test } from 'claude-code/testing'

test('/ping answers ok', async ($, on) => {
  const answer = await $.command.run({ command: 'ping', args: '' })
  expect(answer.text).toBe('ok')
  expect(answer.text).not.toBe('error')
})
```

She saves the file with a name ending in `.test.ts` and runs `claude plugin test` from her shell. The command exits with status 1 when a test fails.